`default_headers` and `extra_headers` are matched case-insensitively in v1 of the Anthropic Python SDK. If two casings of one header name appear across them, the later entry replaces the earlier one, even a header that the SDK sets itself. To keep both values, send one comma-joined value. Header values must be `str`; `bytes` now raises an error, so call `.decode()` first.

```python
from anthropic import Anthropic

client = Anthropic(default_headers={"USER-AGENT": "my-app/1.0"})  # replaces the SDK's User-Agent
client.messages.create(..., extra_headers={"X-Signature": signature_bytes.decode()})
```